A health plan's finance director will read only the chat summary of a billing screen. She asks whether the dollar amounts in that summary are the computed figures or the assistant's rounded retelling.

The fraud-detection skill in Anthropic's anthropics/healthcare repository sets this in its "Relay" step. Claude is told to relay the ranked referrals, each with NPI (the provider identifier), schemes, exposure $ and confidence, along with the total exposure. These come from the workflow result, and they are to be given verbatim wherever the result cites numbers. If `meta.disclaimer` is set in the result, Claude must surface it.

The instruction also sets a limit: "Do not add any dollar or rule the deterministic floor did not produce." The deterministic floor is the detection layer of scripts that runs with zero model calls, and every dollar or rule allegation in the skill traces back to it.